Hitting a usage limit partway through a run leads to a pause in one part of Claude Code, and the run picks up again once the limit has reset. This pause-and-continue behavior arrived on November 12, 2026, with version 2.1.323. It was introduced for workflows that run in the Code tab of the desktop app.